For trademark confusion, the `infringement-triage` skill in the ip-legal plugin of Anthropic's claude-for-legal repository tells Claude to use the applicable circuit's multi-factor test and to cite it. The named tests are du Pont, Polaroid and Sleekcraft, with room for another. Case citations and the logic for picking among them are kept in the `clearance` skill. Claude then walks each factor and flags what cuts each way, producing a triage and not a finding.